**Do I have to unzip my tarball locally before giving it to a Managed Agents session?**

You can skip that step. Archives such as `.zip` and `.tar.gz` can be mounted in a Claude Managed Agents session (beta), and the agent can extract them using bash inside the sandbox. With the Python SDK, where `agent` and `environment` already exist:

```python
file = client.files.upload(file=Path("project.tar.gz"))

session = client.beta.sessions.create(
    agent=agent.id,
    environment_id=environment.id,
    resources=[
        {
            "type": "file",
            "file_id": file.id,
            "mount_path": "/project.tar.gz",
        },
    ],
)
```

The archive lands at `/mnt/session/uploads/project.tar.gz`, and the agent unpacks it from that path. This upload route uses the Files API. On Amazon Bedrock, sessions get files without that API.